Adspirer Ads & Performance Marketing Agent is a plugin listed on the Claude marketplace at claude.com. Its listing describes it as a PPC (pay-per-click), paid social and retail media agent that handles ad management, optimization and reporting. The ad platforms it names are Google Ads, Meta, TikTok Ads, LinkedIn, Amazon, Bing, Walmart and ChatGPT Ads, and it adds GA4 (Google Analytics) and Search Console alongside them.